Two teams share the backend of a museum audio-guide app built on the Claude API. One wrote custom tools for exhibit lookup, and the other added Anthropic's web search. Both planned wrapper code to control loading, access and argument checking, until a developer asked whether the API handles that already.

It does, through optional properties set on each entry in the request's `tools` array, user-defined tools included:

- `cache_control` sets a prompt-cache breakpoint.
- `strict` makes tool names and inputs follow the definitions.
- `defer_loading` loads the tool on demand.
- `allowed_callers` restricts who can call the tool.
- `input_examples` supplies sample inputs.
- `eager_input_streaming` controls fine-grained input streaming.

Availability depends on the kind of tool. The exhibit lookup tool is user-defined, so all six are available to it. Web search is a server tool, run on Anthropic's infrastructure, so `input_examples` and `eager_input_streaming` are unavailable there.